**Q: Our support bot renders a report that takes several minutes, and the whole conversation freezes until it's done. Does the Claude Messages API offer anything better than blocking?**

Yes, a feature called async tools. When Claude calls the slow tool, your application answers the call right away with a placeholder result and starts the real work. Claude keeps working in the meantime, and you send the tool's real result once it's ready. The placeholder is a `tool_result` block whose `status` is `"running"`:

```json
{ "type": "tool_result", "tool_use_id": "toolu_01", "content": "Report started. It's still rendering.", "status": "running" }
```

When the report is done, send a second `tool_result` block with the same `tool_use_id` and the actual output. The wait tool, `{ "type": "wait_20261101", "name": "wait" }`, must also be declared in `tools`.